**Q: There's a `metadata.user_id` of `cma-server` in request bodies from our self-hosted Claude Managed Agents server. Is that tracking our users?**

Despite the field name, no. `cma-server` is a fixed label that model calls can carry in the request body, and every server uses the identical value. The label alone therefore can't single out your deployment, your users, or your sessions. What it does allow is counting: where a call reaches Anthropic, Anthropic can use the label to count usage of self-hosted Managed Agents. Because it sits in the body, it still serves that purpose if a proxy has stripped the `User-Agent` header, which names the server software and version.